**My understanding is that the Bronto connector can tell me where our monitoring has gaps, beyond answering questions about individual events. Correct?**

Correct. With the Bronto connector you can ask Claude about coverage itself. It can tell you which datasets are ingesting data but have no monitoring, which are heavily ingested but never searched, which have gone stale, and where errors are concentrated. Claude can audit monitoring, search and ingestion coverage per dataset, and pull org-wide error summaries at no search cost, according to Bronto's listing in the Claude marketplace. The connector's tool list includes `get_coverage` and `get_error_summary`. A plain request such as "which of our datasets are ingesting but unmonitored?" is the kind of question this supports.